**Q: Which skill in the Automations.app LinkedIn Ads Optimizer does the overall audit?**

That is `linkedin-ads-audit`, one of the 12 read-only skills in the LinkedIn Ads Optimizer – Automations.app plugin on the Claude marketplace. Its listed job is to audit LinkedIn Advertising in Campaign Manager across six areas: B2B campaigns, lead generation, targeting, creative, conversion measurement and qualified pipeline. Other skills in the same plugin concentrate on narrower subjects, such as `linkedin-ads-creative` for ad creative and `linkedin-ads-attribution` for reconciling Campaign Manager with web analytics and CRM. A separate skill, `linkedin-ads-action-plan`, translates an audit into an action plan.